An events producer runs online panels and is tired of mailing green fabric to every speaker. He asks his engineer whether Zoom itself can separate speakers from their rooms, and what else that would allow.

The feature is alpha channel mode in the Zoom Windows Meeting SDK, which supplies a mask for removing participant backgrounds from raw video frames. The Zoom plugin's raw video capture guide names four uses. As a green screen alternative, it removes backgrounds without a physical green screen. Custom virtual backgrounds replace what is behind a participant with a custom scene. Mixed reality renders participants in 3D virtual environments. Video compositing layers participants over other content.

The engineer needs to be the meeting host with a raw streaming token, use raw data capture, and then turn the mode on:

```cpp
if (videoCtrl->CanEnableAlphaChannelMode()) {
    SDKError err = videoCtrl->EnableAlphaChannelMode(true);
}
```